**Lagging indicators for the Stage 6 monitoring loop**

The lagging indicators for Stage 6 (Maintain) of the AI-native SDLC playbook are two measures of outcome. One is the share of the Claude monitoring agent's findings that become merged fixes, found by comparing the triage queue with actual PR history. The other is repeat incidents of the same class. That count should fall, because each shipped fix adds a case to the eval suite.